**Federation endpoints in the Claude API**

The Federation endpoints are organization endpoints in the Claude API that manage workload identity federation (WIF). They fall into three groups, all under `/v1/organizations/`. The first group handles federation issuers, the second handles federation rules, and the third handles the workspaces attached to a particular federation rule.

```
/v1/organizations/federation_issuers
/v1/organizations/federation_rules
/v1/organizations/federation_rules/{federation_rule_id}/workspaces
```

Calls to any of them need an OAuth access token with the `org:admin` scope.